`latest` is a literal that the Claude Enterprise Plugins API accepts in place of a version ID on `GET /v1/organizations/plugins/{plugin_id}/versions/{version}`. It resolves to whichever version the plugin's `latest_version_id` identifies when the request is made. The download path, `GET /v1/organizations/plugins/{plugin_id}/versions/{version}/content`, does not accept it and needs an actual version ID. Get one from the plugin's `served_version_id` or `latest_version_id`, or request `GET /v1/organizations/plugins/{plugin_id}/versions/latest` and use the version it returns.